"Analog Meditation", "Organic Systems" and "Geometric Silence" are example design philosophies (aesthetic movements) in canvas-design, a visual art skill for Claude in Anthropic's anthropics/skills repository. "Analog Meditation" is quiet visual contemplation through texture and breathing room, with paper grain, ink bleeds, vast negative space and a Japanese photobook aesthetic. "Organic Systems" relies on natural clustering and modular growth patterns, expressed in rounded forms. "Geometric Silence" is pure order and restraint, with grid-based precision, where Swiss formalism meets Brutalist material honesty.